Priya sells handmade candles online and runs her store's returns through Redo. She already has Claude open most of the day, and she wonders whether she can deal with returns and check her store's numbers from there instead of switching tools.

The Redo plugin, listed on the Claude marketplace, is made for this. Its listing describes its purpose in one line: "Manage returns, analytics and the rest of your Redo store from Claude." That covers both of her tasks, along with other parts of her Redo store.

To get it, Priya opens the listing at claude.com/marketplace/plugins/redo and selects "Add to Claude," which opens in a new tab. The plugin includes a Redo connector and two skills, redo-analytics for questions about store numbers and redo-process-return for handling returns.